**A find-and-replace turned `httpx>=0.27` into `httpx2>=0.27` in our `pyproject.toml`. A colleague says to delete the line because `anthropic` 1.x installs `httpx2` anyway. Who's right?**

Neither, assuming your code imports `httpx2` directly. The `anthropic` Python SDK 1.x does install it transitively, but a package you import yourself should be declared, so the line stays.

The specifier is the wrong part. `httpx2`, the maintained fork of `httpx`, has its own version line that begins at 2.0, and a specifier from the old `httpx` pin must never be copied over. Write this:

```
httpx2>=2.0
```

Alternatively, match the version `anthropic` resolved; `pip index versions httpx2` helps with that. If no module of yours imports `httpx2`, there is nothing to declare.